**I want a metric for "we gave up waiting on Claude" that's separate from connection failures. Do all the SDKs give timeouts their own error?**

Not all of them. A client timeout means that the SDK stopped waiting for the Claude API, and the handling varies by language.

Ruby has a dedicated `APITimeoutError`. Rescue it before `APIConnectionError`, which also covers timeouts. Rust has `CallError::Timeout(error)`, plus `StreamError::Timeout(error)` when the wait ends in mid-stream.

Java, PHP and Go group timeouts with connection failures. Java raises `AnthropicIoException` for both, and PHP raises `APIConnectionException` for a client timeout or a connection failure before a response arrives. In Go, both show up as a non-`nil` `err` that isn't a `*anthropic.Error`.

A client timeout is also distinct from a 504, which is an error response with an HTTP status.